# Decision guide: which built-in tools should a Claude Agent SDK agent get?

Configuring an agent with the Claude Agent SDK (Python or TypeScript) involves two separate questions. What may the agent do? Tools answer that. How much human oversight do you want? The permission mode answers that. This guide covers the choice of tools.

| If the job is to... | Use this set | Capability |
| - | - | - |
| Inspect code and report without changing it | `Read`, `Glob`, `Grep` | Read-only analysis |
| Understand code and change files | `Read`, `Edit`, `Glob` | Analyze and modify code |
| Read, change files and run terminal commands | `Read`, `Edit`, `Bash`, `Glob`, `Grep` | Full automation |

After picking a row, decide which option receives the list, because two options accept tool names and they have different effects.

**Choose `tools` when the set is a boundary.** Passing a set as `tools` limits the agent's built-in tools to that set. A reviewer that must stay read-only needs `Read`, `Glob` and `Grep` passed this way.

**Choose `allowedTools` (Python: `allowed_tools`) when the set is a pre-approval.** The listed tools are approved in advance, but the agent can still call tools outside the list, subject to the permission mode. Writing `Read`, `Glob`, `Grep` in `allowedTools` therefore doesn't make an agent read-only.

The quickstart's bug-fixing agent shows the difference. It pre-approves only `Read` and `Glob`, yet it edits `utils.py`, since its permission mode `acceptEdits` auto-approves file changes.